**Q: My understanding is that "Claude on Google Cloud: Monitoring and Securing Agents at Scale" goes through building an agent, restricting it, and monitoring it, all aimed at production. Have I got that right?**

Yes. The webinar, presented by Anthropic and Google Cloud, describes a production approach in three parts. The agents are Claude agents built with the Claude Agent SDK. Guardrails are applied at every tool call the agent makes. Traces and audit events are sent into Google Cloud Observability.

Together these parts respond to the two questions the webinar raises for security and IT teams, namely how to enforce what an agent is allowed to do and how to trace and audit what it actually did.